**Code review: key registered, workspace never touched**

*Reviewing a PR that sets up a customer-managed encryption key (CMEK) for one of our Anthropic workspaces. It calls `create` on `external_keys` and stops there. The author says that's everything. Is a step missing?*

Yes, the attachment is missing. In the Admin API, linking a CMEK external key to a workspace is a workspace update, so it goes through the workspaces accessor and not through `external_keys`. With the Python SDK, the PR needs this call after the key exists:

```python
client.beta.organization.workspaces.update("<workspace-id>", external_key_id="ekey_...")
```

The first argument names the workspace, and `external_key_id` carries the ID of the external key. The `client.beta.organization.external_keys` accessor lists only `create` and `validate`, which is why the author found nothing there for attaching a key.